While streaming with `client.messages.stream()` in the Anthropic Python SDK, you can read both the newest fragment and everything accumulated so far without joining pieces yourself. The running total is `event.snapshot`. The fragment is `event.text` for text and `event.partial_json` for JSON. They arrive on the `text` and `input_json` events, which the `MessageStream` yields whenever the API returns a text or JSON `content_block_delta` event respectively.

```python
async for event in stream:
    if event.type == "text":
        print("new:", event.text, "so far:", event.snapshot)
    elif event.type == "input_json":
        print("new:", event.partial_json, "so far:", event.snapshot)
```